A network engineer at a manufacturing site runs a proxy that caps large downloads. Claude Desktop on a third-party platform (3P) is about to reach the site's laptops, and he asks what traffic to expect on the first day.

With Unified Claude on, which is the default in current versions, a device that can run Claude's virtual machine needs the VM workspace bundle. A device that lacks the bundle downloads it from `downloads.claude.ai`, and the download is more than 1 GB. It happens when the user starts their first new conversation.

Because his proxy limits downloads, he needs to change the network so that this download can go through. The same applies to a firewall that restricts downloads. He plans for more than 1 GB on each capable device that doesn't already have the bundle.